Oskar hard-coded the model names in the dropdown of his Go-based writing tool, and he edits that slice by hand. His code already uses the beta client, and he wants to ask the API instead.

Anthropic's Go SDK offers two beta methods under `client.Beta.Models`. `List` calls GET /v1/models, takes `anthropic.BetaModelListParams`, and returns `*pagination.Page[anthropic.BetaModelInfo]`, which suits filling the dropdown. `Get` calls GET /v1/models/{model_id}, takes a model ID string and an `anthropic.BetaModelGetParams` query, and returns one `*anthropic.BetaModelInfo`, which suits looking up the model that a user picked.

```go
page, err := client.Beta.Models.List(ctx, params)        // anthropic.BetaModelListParams
info, err := client.Beta.Models.Get(ctx, modelID, query) // anthropic.BetaModelGetParams
```

Each method also returns an error as its second value, which Oskar checks before using the result.